**Q:** I have a KMS key ARN on my clipboard and no idea where it goes. Is there some security settings page for Claude Platform on AWS?

**A:** It goes on the **Data retention** page. Sign in to the Claude Console through AWS and find **Encryption keys**, where customer-managed encryption keys (CMEK) are added. If you don't see that section, choose **Organization** from the dropdown at the top. Then:

1. Click **Add key** and type a **Display name**.
2. Select your key in **KMS key ARN**. When it isn't listed, click **Enter ARN manually** and paste the ARN.
3. Click **Add**.

Alias ARNs and multi-Region keys are rejected. Attaching the key to a workspace is a separate step that comes next, and it can't be undone.